**I put the login server in `allowed_hosts`, but Claude's Salesforce calls still get no token. What's wrong with my Claude Tag JWT credential?**

You may have listed the wrong host. For an `oauth2_jwt_bearer` Bundle credential in the Claude Tag API (beta, Claude Enterprise only), `allowed_hosts` names the hosts that receive the credential on Claude's requests. The token endpoint's host doesn't need to be there, since the token exchange is sent by Claude Tag and not by Claude.

The host to check is the one in `instance_url`. When a token response includes an `instance_url`, as Salesforce's response does, the access token goes only to the host of that URL. If that host is missing from `allowed_hosts`, no request gets the token at all. Add it to the list, and send `private_key` with that update, because adding a host requires the secret.